Jaz Accounting is a Claude marketplace extension that, according to its listing, makes 358 operations reachable without loading them all at once. It lists 3 meta-tools, a small set of tools that stands in for the full list, and loads the operations a user needs on demand. The listing puts the resulting cost at about 600 tokens of context, meaning the text that the model holds while it works, instead of 78KB.